Each climber on a bouldering gym's training app has an account, and the Java backend prefixes "Member 4812:" to message text so that Claude requests can be tied to a person. The developer wants a proper field for this.

User profiles on Claude Platform provide one. In the Anthropic Java SDK they are non-beta and have a service of their own, `client.userProfiles()`, with three operations:

```java
client.userProfiles().create(...)
client.userProfiles().retrieve(id)
client.userProfiles().list()
```

The backend creates a profile for a climber and keeps the profile id that comes back. It then attaches that id to a message request with `.userProfileId(id)` on `MessageCreateParams`. As the feature is non-beta, this is the `MessageCreateParams` from `com.anthropic.models.messages`, sent with `client.messages()`.